**Q: Someone told me Claude Platform scores Agent Skills for you automatically, so I haven't set up any testing. Is that accurate?**

No. There is not currently a built-in way to run evaluations for an Agent Skill, the set of instructions in a `SKILL.md` file that Claude loads when relevant. Developers can create their own evaluation system to fill that role.

The missing runner doesn't make testing optional in practice, because evaluations are your source of truth for measuring how effective a Skill is. A simple data-driven format works as a starting point: Anthropic's example records the `skills` involved, a `query`, the `files`, and an `expected_behavior` list that acts as a rubric. Run your scenarios, then compare the results with Claude's baseline performance without the Skill.